A setup script for a real-estate listing assistant creates a Claude agent and stores its ID in a shell variable. The value arrives wrapped in quotation marks, and the developer has been stripping them with `sed`.

The Anthropic CLI, `ant`, has a flag for this: `-r`, long form `--raw-output`. If the transformed result is a string, it is printed without quotes, following jq semantics. The flag pairs with `--transform`, which takes a GJSON path that selects a field from the response:

```sh
AGENT_ID=$(ant beta:agents create --name "My Agent" --model '{id: claude-sonnet-5-6}' \
  --transform id -r)
```

`--transform id` picks the ID from the response, and `-r` removes the quotes, so `AGENT_ID` holds the bare scalar. Agents are a beta resource, and the `beta:` prefix makes the CLI send the right `anthropic-beta` header.